`useMyself()` is the hook in `@zoom/videosdk-react`, the React SDK for the Zoom Video SDK, that returns the local user in the current session. The example in the Zoom plugin for Claude reads two fields from the result, `userName` and `bVideoOn`, and uses them to display the name together with the text "Video On" or "Video Off".

```tsx
const myself = useMyself();

return (
  <div>
    {myself.userName} - {myself.bVideoOn ? 'Video On' : 'Video Off'}
  </div>
);
```